**Isn't "limited networking" the same switch as turning off the web tools?**

*I set `BetaLimitedNetworkParams` in my Rust code and assumed that took care of web fetch and web search for my Claude Managed Agents agent too.*

They are configured in two separate places. Network access belongs to the environment and is set on its cloud config. The web fetch and web search tools belong to the agent and are enabled or disabled in its toolset:

```rust
// Environment: network access
let config = BetaCloudConfigParams::new().networking(BetaLimitedNetworkParams::new());

// Agent toolset: web tools
let toolset = BetaManagedAgentsAgentToolset20260401Params::new()
    .add_config(BetaManagedAgentsWebFetchToolConfigParams::new().enabled(false))
    .add_config(BetaManagedAgentsWebSearchToolConfigParams::new().enabled(false));
```

The first value goes to `EnvironmentCreateParams` through `.config(...)`, and the second goes to `AgentCreateParams` through `.add_tool(...)`. Both are beta types in the `anthropic` crate.